Claimed exemptions, response deadlines and extension mechanisms cited from training knowledge are especially prone to fabrication, so a reviewing lawyer needs to know when no research tool backed them. That warning belongs in the **Sources:** line of the internal reviewer note whenever no connector (Westlaw, EUR-Lex or a regulator site, or a firm's research MCP) is configured or returns results. It stays off the letters to the data subject, gets no separate banner, and leaves inline `[model knowledge — verify]` tags in place. This check is the research-connector pre-flight in `dsar-response`, the Data Subject Access Request skill in Anthropic's privacy-legal plugin.